**Q: When did Claude 3D Builds come out, and is it a finished release?**

Anthropic announced Claude 3D Builds on Dec 21, 2026, and it arrived as a beta rather than a general release. The announcement appeared as an entry in the Claude changelog under the title "Introducing Claude 3D Builds, now in beta." That entry names Claude as the product and gives the account type as Individual, so it was listed for individual accounts. Claude 3D Builds is the feature in which you describe an object you want to make and Claude designs a 3D model of it. If you need to cite the launch, the date to use is December 21, 2026, with the beta label attached.